Adaptive thinking and effort are the destination for Claude Platform requests that still name a fixed number of thinking tokens. The fixed-budget approach is deprecated, and its remaining purpose is to serve earlier models that have no adaptive thinking. A request uses the older approach when its thinking type is `"enabled"` and it sets `budget_tokens`. That combination is called extended thinking, and its fields appear in the API reference as `thinking_config_enabled` on `messages`.